**Q: Status says `idle`. That's finished, right? (Claude Managed Agents)**

Not on its own. In Claude Managed Agents, a session status of `idle` doesn't establish that the turn is over. Look at the latest `session.status_idle` event and go by its `stop_reason`. When `stop_reason.type` is `requires_action`, the session is waiting on your client, for example for a decision on a tool call that needs confirmation, and your loop should keep reading.

A TypeScript SDK client breaks out of the stream on an idle event only with this full check:

```ts
if (event.type === 'session.status_idle' && event.stop_reason.type !== 'requires_action') break
```

The other exit is a `session.status_terminated` event. After a reconnect, the history may hold several idle events, and the latest one is the one that counts.